**How your team receives Safety Cases under EFS**

A team on Claude Platform that reviews its own Safety Cases under the Enterprise Frontier Safeguards (EFS) beta needs a way to get them. If no bucket in your cloud account is chosen for them, the only route is the Safety Cases API, which your organization must have access to. Choosing a bucket for this purpose is optional on Claude Platform, while on Claude Platform on AWS it's part of setting up the workspace. The Claude Console setting, on the workspace's Data retention page, is named **Safety Case and Transcript storage**.